Before a hospital's software team adds a new tool to Claude, their manager likes to know who stands behind it. Was it written by a hobbyist, a reseller, or the people responsible for the clinical vocabulary it serves? For the SNOMED CT Terminology connector, the Claude marketplace listing gives the answer: it is "Built and maintained by SNOMED International, the owners of SNOMED CT." The organization that owns the terminology is therefore also the one that develops the connector and keeps it up. The data path leads to the same place, since the connector gives Claude direct access to SNOMED CT through SNOMED International's terminology server.